**I cached `ip_ranges_version` yesterday and want to use it for today's Claude IP allowlist write. What happens if the list changed overnight?**

You get a 409 and nothing is saved. In the IP allowlist Admin API (beta), `POST /v1/organizations/ip_allowlist` returns 409 when two things are true: the version you sent no longer matches the stored list, and your request would change that list. To recover, read the list again, apply your change to the fresh ranges, and send the result. In the Python SDK:

```python
import anthropic

client = anthropic.Anthropic()
fresh = client.beta.organization.ip_allowlist.retrieve()

client.beta.organization.ip_allowlist.update(
    ip_ranges=[*fresh.ip_ranges, "2001:db8::/48"],
    ip_ranges_version=fresh.ip_ranges_version,
)
```

Building on the fresh ranges keeps the overnight edit, which yesterday's copy of the list would have overwritten.